# Reference card: outputs of a TypeScript browser driver

For subclasses of `BetaAbstractBrowserToolset20260801` in Anthropic's TypeScript SDK. The browser toolset class is in beta. A member is one browser action that Claude can call.

**Declaring members.** Use method syntax. Arrow-function fields don't qualify, because the SDK's lookup goes through the prototype. The `type` member is written `type_`.

**Return values**

| Return this | From these members |
| --- | --- |
| A string | `read_page`, `get_page_text`, `find`, `read_console`, `read_network`, `javascript_exec` |
| `BetaScreenshotResult` | `screenshot`, `zoom` |
| `BetaBrowserNavigateResult` | `navigate` |
| One tab entry | `new_tab`, `switch_tab` |
| A list of tab entries | `list_tabs` |
| Nothing | `close_tab` |
| Nothing, or one line of text | All remaining members |

**Entries for `state_changes`.** The `browserState` method reports the open tabs together with what changed since its last report. The changes are opened tabs, download events and these two objects:

```typescript
// One per navigation that your request hook blocked
const refused = { type: "navigation_refused" };

// One per native dialog that your driver dismissed
const dismissed = { type: "dialog_dismissed", kind, message };
```

Here `kind` and `message` are variables describing the dialog. Python drivers express the same entries as `anthropic.tools.browser.BetaNavigationRefused()` and `anthropic.tools.browser.BetaDialogDismissed(kind=..., message=...)`.

**URLs you emit.** Three kinds reach Claude as the driver wrote them: tab URLs, download URLs and the URL that `navigate` returns.

- The SDK does: swap line breaks and other control characters for spaces, trim both ends, and cut at 4,096 characters.
- The SDK doesn't: parse the URL.
- The consequence: embedded usernames and passwords, `file:` paths and `data:` contents are all visible to Claude.